Extending Claude Science beyond its pilot groups means replacing per-lab installs with something Research IT manages. Each group gets a standard host for the locally running daemon, the network allowlist is vetted, compute-dispatch targets are defined, and a curated skill catalog is seeded from the pilot. More groups also receive the skills and specialists that worked earlier. Anthropic's Claude Science adoption roadmap calls this a managed deployment pattern and assigns it to the scale phase.